`MCP_CONNECTION_NONBLOCKING=true` applies to `-p` mode in Claude Code and skips the wait for MCP (Model Context Protocol) connections entirely. It was added in version 2.1.89 (April 1, 2026). That release also bounded connections to `--mcp-config` servers at 5 seconds, where previously they blocked on the slowest server.